**Transition of Standard and Premium seats at renewal**

A seat-based Claude Enterprise plan with the legacy Standard and Premium seats transitions to the usage-based single Enterprise seat model at its next contract renewal. Under that model usage is billed separately from the seat fee. An organization that prefers to migrate ahead of its renewal can reach out to its Anthropic Contact or the Anthropic Sales team. Spend limits should be reviewed before the move, since they count all usage afterward.